# How to run Claude Code unattended with features from 2.1.259 and 2.1.260

A headless session of Claude Code is one run with `-p` or through the Agent SDK. These steps use what two releases added for such sessions.

1. **Validate plugins in a form that a script can read.** Version 2.1.259 added `--json` to the validation command, which produces a machine-readable report.

   ```bash
   claude plugin validate --json
   ```

2. **Decide what happens to prompts.** On an unattended headless host, pass `--permission-prompts none`, also new in 2.1.259. Whatever would have prompted is denied automatically, while the active permission mode (including auto mode) goes on deciding.

3. **Use the commands that reached headless sessions in 2.1.260.** `/reload-plugins` was added to them, so it appears in the command lists of Claude Code Desktop and the SDK. `/advisor` gained a text form for the desktop app, Remote Control and other headless sessions:

   ```
   /advisor
   /advisor <model>
   /advisor off
   ```

4. **Plan for background commands that keep going.** From 2.1.260, a background command started by a subagent has no one-hour time limit. It runs until it exits or is stopped, as it would in the main session.

5. **Read runner outcomes with the new behavior in mind.** On a self-hosted runner, `--kill-session-after-min` in 2.1.260 releases a session that is only waiting on its user instead of killing it and reporting a failure. That session is paused and resumable on the next message.